Every quarter, a third-grade teacher writes twenty-six report cards in her school's fixed format, and she is tired of explaining that format to an AI assistant each time. She also adapts lessons for readers at different levels. Claude for Teachers, Anthropic's free offering for US K-12 educators and districts, addresses both through Claude Skills. Skills for lesson planning and for differentiation are already built in, so she does not need to create those. Teachers can also customize their own Skills; Anthropic's examples are a rubric and a teacher's report-card format. She could capture her school's format in a Skill, and Anthropic says Claude follows such a Skill every time. Skills for teaching workflows are part of the free plan for verified US K-12 teachers.